A fitness wearable maker's backend uses strict typed models everywhere, and a developer is about to do the same for Security posture events from the Activity Feed of Claude's Compliance API: a closed enum for `action`, a fixed list for `control`, and an error on any extra key.

That design is too rigid for these activities, which record changes to attestations (the organization's recorded values for security controls). A consumer should follow three rules. It passes through any value of `control`, `action`, or another field that it does not recognize. It ignores unexpected fields. It treats a missing key and a `null` value alike.

In Python, `dict.get` satisfies all three:

```python
def normalize(activity: dict) -> dict:
    keys = ("control", "action", "status", "previous_status", "review_date")
    return {k: activity.get(k) for k in keys}
```

Unknown values survive unchanged, extra keys are dropped, and both absent and `null` become `None`.